**Q: I'm a bit nervous about hooking an AI up to my brand's accounts. If I use Windsor.ai for Social Media, could a post go live or a comment get deleted without me seeing it first?**

According to the Windsor.ai for Social Media listing in the Claude marketplace, no: "Claude asks you to confirm each change before it runs." The confirmation is described as applying to each change made through this connector, and it comes before the change is carried out. The changes the listing puts under that statement include publishing an Instagram Reel, deleting an Instagram comment, scheduling a Facebook Pages post, editing a YouTube video's privacy and updating the hours on a Google Business Profile.